`book-appointment` is the skill in the Appointment Booking for GoHighLevel plugin, listed in the Claude marketplace, that books an appointment in a GoHighLevel calendar. It works for an existing customer or a new one, and the booking is made after approval. Its description ties it to requests worded as book, schedule, put in the calendar, make an appointment, sign up or add a visit.